# Decision guide: choosing a Claude Code setting to shape memory and context

Each need below maps to one key in a Claude Code settings file. "Any file" means user, project, local or managed settings.

**You want Claude to stop using auto memory.** Set `{"autoMemoryEnabled": false}` in any file, and Claude will neither read nor write the auto memory directory. The key is a Boolean whose default is `true`. Switching it with `/memory` in a session saves the choice to your user settings.

**You want auto memory kept, but in a different place.** Use `{"autoMemoryDirectory": "~/my-memory-dir"}`. The path must be absolute or start with `~/`, and it replaces the per-project location `~/.claude/projects/<project>/memory/`. In project or local settings it is subject to the workspace trust rule used for hooks.

**Unrelated CLAUDE.md files keep loading in a large monorepo.** List them in `claudeMdExcludes`, in any file, as glob patterns or absolute paths, for example `["**/vendor/**/CLAUDE.md"]`. Matching is done against absolute file paths, and an unset key means every CLAUDE.md found is loaded. Only user, project and local memory files can be skipped; managed policy CLAUDE.md files always stay.

**Your organization wants the same instructions for everyone, with no extra file to ship.** Put the text in `claudeMd`. This key has no default value and is valid in managed settings alone. Its contents load as organization-managed memory ahead of user and project CLAUDE.md files.

**Build or test logs keep arriving as a preview and a file path.** If a verbose build or a full test-suite log routinely exceeds the default 30,000 characters, and Claude should read it without opening the file, raise the limit with `{"bashOutputMaxChars": 100000}`. This needs Claude Code v2.1.261 or later.